Outbound proxy logs are all that a network administrator at a ferry operator can see. Two internal apps call Claude, a timetable assistant and a complaint sorter, and both owners simply say "it's on Google Cloud." The administrator must record which service each app depends on.

Google Cloud carries two Claude offerings, and the host in the request URL tells them apart:

| Host in the log | Offering | Operator |
|---|---|---|
| `claude.googleapis.com` | Claude Models on Google Cloud (Anthropic managed) | Anthropic |
| Any host containing `aiplatform`, such as `aiplatform.googleapis.com` | Vertex AI, or Claude Models on Google Cloud (Google managed) | Google |

If the timetable assistant's traffic goes to `claude.googleapis.com`, it uses the Anthropic-managed API. For the complaint sorter, the administrator should search for the substring `aiplatform`, since `aiplatform.googleapis.com` is only one example of a Vertex AI host.